Every Monday, the operations lead at a wedding-planning marketplace clicks through the Claude Console to set up areas for new projects, retire finished ones and reshuffle who works where. She wants a script to take over the chore.

Those areas are workspaces, which separate Claude API usage by project, environment or team within one organization. The Admin API on Claude Platform manages them programmatically: it creates, lists and archives workspaces, and it adds, updates and removes workspace members.

Her script needs Admin API credentials, such as a Console Admin API key, because these endpoints belong to the Admin API. Workspaces themselves and organization members are managed at the organization level, not from inside a workspace, so a key scoped to a single workspace can't do the job. In the Python SDK, the calls sit under `client.organization.workspaces`.